Knowledge workers looking for worked examples of research synthesis, meeting prep, inbox triage or catching up after time away can find them in Anthropic's Claude Cowork product guide, under the heading "Popular use cases." Anthropic frames these as seven of the most common ways people in such jobs use Claude Cowork. Each example sets out a situation, a request to make, the output to expect and tips for improving it. Roles such as an analyst or a chief of staff appear only as illustrations, since the guide says the patterns apply to many kinds of work.